**One key for groups and their members**

A script that lists every group and then fetches each group's members crosses a scope boundary halfway through. The first step, `GET /v1/compliance/groups`, needs `read:compliance_org_data`, as does retrieving a single group by ID. The second step, `GET /v1/compliance/groups/{group_id}/members`, needs `read:compliance_user_data`. For the Claude Compliance API to serve the whole run, grant the two scopes together when creating the Compliance Access Key.